Owen, a consultant building a report-writing agent, attaches reusable instructions and long-term notes to it, then sees blocked requests in the logs and assumes that something is broken.

He is on the `openshell/` demo in anthropics/claude-quickstarts, which runs Managed Agents sessions in NVIDIA OpenShell sandboxes confined by `policy.yaml`. That policy allows only the six routes used by a session with no skills and no memory store, and the demo covers neither feature. These messages are therefore expected: `failed to download skill` in the worker log, and `DENIED` on `/v1/skills/...` or `/v1/memory_stores/...` in `openshell logs`. The worker carries on without the skill.

The demo's runbook gives two routes forward. For skills, Owen bakes the skill files into the image. For memory, he uses the `docker-memory/` demo, which mounts the session's memory store at `/mnt/memory/<slug>` and syncs it back.